**Q: I keep seeing a "Common Room" folder in Anthropic's knowledge-work-plugins repo on GitHub. What does it actually do?**

It's a partner-built plugin that connects Claude to Common Room's MCP server and adds ten skills for go-to-market (GTM) work, the everyday workflows of a sales rep. Its README lists account research, contact research, call prep and follow-up, personalized outreach, prospecting, account and champion watchlists, contact actions, manager reporting, ROI attribution and weekly briefings. According to the README, every output is grounded in Common Room signal data: 1st-party product signals, 2nd-party community signals, 3rd-party intent signals, and research from RoomieAI and Spark. The plugin lives under `partner-built/common-room` in the anthropics/knowledge-work-plugins repository.